**How do I archive one thread in a session without archiving the whole session?**

The Claude API beta reference has a dedicated operation for this, called Archive Session Thread. Send a POST request to the thread's `archive` path, filling in both the session's identifier and the thread's identifier:

```
POST /anthropic/v1/sessions/{session_id}/threads/{thread_id}/archive
```

Threads are nested under their session, so `session_id` comes first in the path and `thread_id` comes after `threads`. The session itself has a different operation, Archive Session, at `POST /anthropic/v1/sessions/{session_id}/archive`. To target a single thread, use the longer path that includes `/threads/{thread_id}` before `/archive`.